**How do AWS credentials get to Zoom Scribe in batch mode, and should I copy the quickstart's approach for production?**

Batch mode commonly injects AWS credentials into the request payloads. That finding comes from the Samples Validation reference in the Scribe skill of the Zoom plugin for Claude, which lists it among the things Zoom's official `scribe-quickstart` confirms. The sample itself uses environment-injected AWS credentials.

Copying that into production deserves a second look. The reference lists it as a caveat and says production pipelines may prefer pre-signed URLs, or short-lived STS credentials only. It phrases this as a possible preference for production rather than as a requirement.